The Claude Haiku 5.5 migration guide is Anthropic's set of instructions for moving Messages API code onto Claude Haiku 5.5. Its main path starts from Claude Haiku 4.5. Code that calls Claude Haiku 3.5 or Claude Haiku 3 makes the same changes and then a second group of extra ones. The guide lists the new model ID, the settings that return errors, the thinking changes, and a checklist arranged by starting model. Agents built on Claude Managed Agents fall outside it and follow separate steps for moving an agent to a new model.